**Am I right that Pitch Agent's 3-statement-model is for filling in a template I already have?**

Yes, that matches how the Claude marketplace listing describes it. The 3-statement-model component of the Pitch Agent plugin is there to "Complete, populate and fill out 3-statement financial model templates". The three statements in question are the Income Statement, the Balance Sheet and the Cash Flow Statement. Its stated trigger is a request to fill out model templates, so an analyst holding an unfinished template that covers those three statements has the case this component is meant for.